Two colleagues at a consultancy hit confusing errors in the same week. One, on a Mac, sees Claude Code's sandbox fail to start. The other, working through Amazon Bedrock, is told that a model identifier is invalid.

Claude Code 2.1.333 made both messages clearer. When macOS refuses to start the sandbox with `sandbox_apply: Operation not permitted`, the error now names the likely cause, which is another sandbox. The Mac user can begin by checking for one, bearing in mind that the message calls it likely rather than certain.

For Bedrock, the "model identifier is invalid" error changed for the case in which Claude Code can't confirm a region prefix such as `eu.`. It now says so and explains how to fix it, so the second colleague follows the steps in the message.